A Cowork reminder waits if Claude is already waiting for you in the same conversation when the reminder falls due, for instance for your answer to a question Claude asked. The reminder comes after you respond there. For a reminder that you requested yourself, Claude Desktop shows a notification. Archiving the task or thread before you respond makes Claude Desktop turn the reminder off. All of this applies where an organization deploys Claude Desktop with its own model provider.